An admin console for a chain of fitness studios shows "something went wrong" for every failed lookup of Claude's Slack setup. Its developer wants messages that separate a mangled ID from one that points at nothing.

The Claude Tag API, a beta API that manages Claude Tag in Slack for Claude Enterprise organizations only, draws that line with status codes. An `id` that isn't a valid identifier of its kind returns `400`. A valid one can still return `404`:

* A channel ID (`slch_`) or workspace ID (`slws_`) returns `404` if it names none of the organization's channels or workspaces.
* A credential ID (`apc_`) or domain entry ID (`apr_`) returns `404` if the Claude Tag Bundle named in the path doesn't hold it.

For a credential or domain entry `404`, her console can prompt users to check the `{bundle_id}` in the path too.